Hook matching in Claude Code is case-sensitive. The `matcher` value, which picks the tools a hook responds to, has to use the same capitalization as the tool names, and those names are capitalized: `Bash`, `Edit`, `Write`, `Read`. A lowercase value such as `"bash"` does not match the `Bash` tool, so the hook never fires. The corrected entry is:

```json
"matcher": "Bash"
```